To debug problems quickly, an operations engineer named Kwame has middleware that records every request and response body, and an error tracker that captures full payloads. His team is about to let its Claude connector receive and return users' files.

With file transfers (the experimental MCP extension `io.modelcontextprotocol/files`), some of those payloads must not be recorded. An MCP server should keep five things out of logs, traces, and error reports: target URLs, target headers, form fields, inline file data, and an upload's `requestState`. A target is the object in the server's response that says where Claude sends or gets one file. When its URL carries its own authorization, such as a short-lived signature, anyone who has it can use it until it expires. Kwame needs to strip these values in all three places: the logging middleware, the tracing, and the error tracker.